# Decision Guide: Where to Get Structured JSON, and What to Do With the Result

**Question 1: Does the job need tools?**

- *No, it is one turn with no tool use.* API Structured Outputs, used directly with the Claude API, covers single-turn requests of this kind.
- *Yes, an agent has to work over several turns.* Use structured outputs in the Claude Agent SDK. The agent calls the tools it needs, including any custom tools you give it, and then returns JSON validated against your JSON Schema.

**Question 2: With the TypeScript Claude Agent SDK, which branch does the result belong in?**

Pass the schema through `outputFormat`, wrap the loop in `try/catch`, and sort each message of type `"result"` into one of three branches:

```typescript
import { query } from "@anthropic-ai/claude-agent-sdk";

const schema = {
  type: "object",
  properties: { name: { type: "string" } },
  required: ["name"]
};

try {
  for await (const msg of query({
    prompt: "Find a chocolate chip cookie recipe and return its name",
    options: { outputFormat: { type: "json_schema", schema } }
  })) {
    if (msg.type === "result") {
      if (msg.subtype === "success" && !msg.is_error && msg.structured_output) {
        console.log(msg.structured_output);
      } else if (msg.subtype === "error_max_structured_output_retries") {
        console.error("No valid output remained");
      } else {
        console.error("Error, or no structured output");
      }
    }
  }
} catch (error) {
  console.log(`Session ended with an error: ${error}`);
}
```

Only the first branch may use the data. The second handles exhausted attempts, and the third takes any run that ended with an error or lacks structured output.

**Question 3: The second branch ran. Is the schema to blame?**

That is not yet known. The error result message has an `errors` list, which shows whether validation failures or a model-fallback retraction caused the failure. A retraction means that a model fallback withdrew a completed output mid-stream. Consult the list first, and debug the schema when it shows validation failures.